**Sign in to Amplitude as Claude** is the Claude Tag Amplitude connector route that reaches Amplitude through Amplitude's hosted MCP server. Its MCP tools let Claude work with charts, dashboards, cohorts, and experiments, and they can create and edit content as well as read it. Claude acts with the roles and project access of the signed-in user, so the route calls for a dedicated Amplitude user to sign in as. It connects only to the server for Amplitude's US data center, `https://mcp.amplitude.com/mcp`.